A smaller viewport and touch input mean an MCP App needs adjustments when it runs in Claude on a phone, even though the design principles carry over unchanged from web. The app, an interactive interface shown in the conversation, is rendered there in a native WebView. Which one depends on the platform: Android uses `WebView`, and iOS uses `WKWebView`.